How long a model's call stays guarded against early execution by a person's mod in Claude Code depends on what happens to it. Reaching `tool.run` clears the call, and an earlier similar one, before lower hooks run. If it is instead refused, dropped, rewritten away, answered by a hook or sent to another machine, it is kept until the person prompts again. Queuing a prompt during a call does not wipe that call or anything rewritten away from it. These retention rules belong to the sec-default mod, which keeps the memory.